The first reply from `/claude-api latency-optimize`, the Claude API skill's latency workflow, keeps questions to a minimum. Apart from its questions about restrictions, it carries either no decision for the user or exactly one. The count is of things the user has to decide, not of numbered items. That decision must be something that neither the request nor the repository settles, such as which workload is meant, and it appears last, after the findings.